**Q: I'm reading the logs in Anthropic's RAG cookbook, and a detailed, useful-looking answer was marked wrong. Why would the judge fail it?**

Detail did not make up for missing key points. In the recorded end-to-end evaluation of the Claude Cookbook guide "Retrieval augmented generation" (July 2, 2024), Claude 3.5 Sonnet judged each generated answer against a reference answer and marked it incorrect when it omitted the reference's key points. One question concerned getting JSON output through tools. The reference called for a single tool, an explicit `tool_choice` setting, and tool names and descriptions written from the model's perspective. The generated answer skipped those points and described the general process of tool usage. The judge granted that some implementation details might be useful but still returned `<is_correct>false</is_correct>`.